**Q: Is it right that Boris Cherny is the person who came up with Claude Code?**

Yes, that is how Anthropic presents him. On the page for its on-demand webinar "Claude Code for Service Delivery," Anthropic calls Boris Cherny "the inventor of Claude Code" when inviting viewers to the session. The same page refers to him as "the founder of Claude Code" when it describes the time reserved for Q&A. His title in the speaker list is Head of Claude Code at Anthropic, and it also appears in the webinar's full name, "Claude Code for Service Delivery: Learn from Boris Cherny, Head of Claude Code."